Qrp is a plugin listed in the Claude marketplace at claude.com/marketplace/plugins/qrp. Its listing describes it as "a local cryptographic inventory for developers and AI agents that carries verifiable coverage and its own limits inside the CBOM." CBOM is short for cryptographic bill of materials. By that description, the CBOM holds both the coverage of the inventory, in a form that can be verified, and the limits of that inventory.